# Design Note: One HTML Report with Interactive Charts

**Goal.** The Claude Cookbook tutorial "Build a data analyst agent with Claude Managed Agents" (April 8, 2026) converts a CSV or a zip of CSVs into a narrative HTML report with interactive charts. It is written in Python with `"anthropic>=2.0.0"` and `python-dotenv`, runs on `claude-sonnet-5-5`, and uses a sandboxed environment and file mounting. Four decisions shape the report.

**Packages.** An environment is a reusable container spec. Listing `pandas` and `plotly` in it means each session begins with both installed, so the agent does not have to run pip install before analyzing.

```python
env = client.beta.environments.create(
    name="cookbook-data-analyst-env",
    config={
        "type": "cloud",
        "networking": {"type": "unrestricted"},
        "packages": {
            "type": "packages",
            "pip": ["pandas", "plotly"],
        },
    },
)
```

**Chart embedding.** The system prompt directs the agent to make every chart a separate `go.Figure()`, to embed each with `fig.to_html(include_plotlyjs=False, full_html=False)`, and to load plotly from the CDN one time in `<head>`.

**Networking.** Loading plotly from its CDN is the reason networking is `unrestricted`. The same setting gives the agent access to the entire internet, so a production deployment should use a host allowlist.

**Output location.** The prompt names `/mnt/session/outputs/` as the destination for `report.html`. Whatever the agent writes there is persisted and becomes available through the Files API (in beta) with `scope_id` set to the session ID. Files elsewhere in the container are not kept.